Adaptive thinking, in which Claude 4.6 and later models and Claude Mythos Preview decide how much to reason, can fire more often than an application wants. A large or complex system prompt is one situation where this happens. Telling Claude when to think is one response:

```text
Thinking adds latency and should only be used when it will meaningfully improve
answer quality - typically for problems that require multistep reasoning. When in
doubt, respond directly.
```

Effort can be the better control on some models. On Claude Fable 5.2, lower the effort level instead of adding this prompt.